The response of List Session Resources (`GET /v1/sessions/{session_id}/resources`), a beta Claude API endpoint for Managed Agents, has two fields. `data` is an array of `BetaManagedAgentsSessionResource` objects, which are the resources for the session, ordered by `created_at`. `next_page` is an optional string or null; it holds the opaque cursor for the next page and is null when there are no more results.